# Planning Memo: Candidates to Replace Claude Sonnet 4.6 in Our Support Bot

Our support bot resends one long product manual with every question, so most of its input is billed as prompt cache reads, meaning tokens served from the prompt cache. It runs on `claude-sonnet-4-6`, released February 17, 2026 and now a legacy model. We can keep calling it, but Anthropic suggests considering Claude Sonnet 5.6, the current Sonnet model, and offers a migration guide for that move.

**Today's caching costs.** On Claude Sonnet 4.6, a 5-minute cache write is $3.75 per million tokens (MTok), a 1-hour write is $6 / MTok, and a read is $0.30 / MTok, a tenth of the $3 input price.

**Read prices elsewhere.** No single percentage covers every model. Claude Sonnet 5.6, Sonnet 5.5, Opus 5.6 and Opus 5.5 charge 5% of base input. Claude Fable 5.2, Fable 5.1, Mythos 5.2 and Mythos 5.1 charge 2.5%.

**Candidates** (each has a 1M-token context window and 128K max output):

- **Claude Sonnet 5.6:** $2 / $10 per MTok input / output, so reads cost $0.10.
- **Claude Opus 5.6:** $4 / $20, reads $0.20, always-on adaptive thinking, October 2026 knowledge cutoff.
- **Claude Fable 5.2:** $8 / $40, reads also $0.20, always-on adaptive thinking, June 2026 cutoff.
- **Claude Haiku 5.5:** from $0.10 / $0.50, adaptive thinking, June 2026 cutoff.

**One setting to control in testing.** The effort parameter steers how much a model with adaptive thinking thinks, and our bot never sets it. On the Claude API, Claude Sonnet 4.6 and Claude Fable 5.2 default to `high`, whereas Claude Opus 5.6, Sonnet 5.6 and Haiku 5.5 default to `medium`. Test results should record the effort level used for each candidate.